Issues discovered the week before an agent goes live are the surprises that typically delay the schedule, Anthropic's forward deployed engineers say. Raised during discovery instead, the same risks and dependencies can be assigned an owner and worked through in parallel with the build. The place to raise them is a draft that also signals early whether the scope is too narrow to scale or too broad to be technically feasible, and that later becomes the starting point for design: the Agent Requirement Document (ARD).